Two people at a kitchen-cabinet manufacturer hit the same wall for different reasons. The engineering head wants to run order-configuration agents on the company's own infrastructure and has no access yet. A developer in a sister division sees only an access notice where the setup and restore instructions should be, although her division already runs such a deployment.

For the engineering head, access to self-hosted Claude Managed Agents is requested through the company's Anthropic account team.

The developer needs no new request if she belongs to a Claude Console organization that already has access. She signs in to the Claude Console at https://platform.claude.com, switches to that organization, and reloads the page she was trying to read. Signing in alone isn't the whole step, because the organization with access has to be the selected one.